# Troubleshooting `Bash` tool results in the TypeScript Agent SDK

These entries cover `BashOutput`, the type that describes what the built-in `Bash` tool returns in the TypeScript Agent SDK.

**Symptom: a command printed errors, but `stderr` doesn't show them.**
The command's error output is in `stdout`. `BashOutput.stdout` holds the command's stdout and stderr merged into one interleaved stream. The `stderr` field has a different job: it carries notices that the tool itself adds, such as a message that the shell working directory was reset. Search `stdout` for compiler errors or stack traces, and treat `stderr` as commentary from the tool.

**Symptom: a command you expected to finish came back with a `backgroundTaskId`.**
That field is present for background commands. Check `timedOutAfterMs` next. It is set when the command reached its timeout and was moved to the background rather than being started there explicitly, and its value is the timeout in milliseconds. The field requires Claude Code v2.1.210 or later, so on older versions its absence says nothing about how the command reached the background.

**Symptom: a backgrounded command ran `cd`, yet the session is still in the old directory.**
Look for `backgroundCwdHint`. It is set when the backgrounded command contained a directory-change builtin such as `cd`, `pushd`, `popd` or `chdir`, and it notes that the session working directory didn't change. This field also needs Claude Code v2.1.210 or later.

A helper that surfaces all three cases:

```typescript
import type { BashOutput } from "@anthropic-ai/claude-agent-sdk/sdk-tools";

function explain(out: BashOutput) {
  console.log("command output:", out.stdout);
  if (out.stderr) console.log("tool notice:", out.stderr);
  if (out.timedOutAfterMs !== undefined) {
    console.log(`task ${out.backgroundTaskId} timed out after ${out.timedOutAfterMs} ms`);
  }
  if (out.backgroundCwdHint) console.log(out.backgroundCwdHint);
}
```